**Verified and community connectors in the Connectors Directory**

The Connectors Directory, Claude's catalog of MCP servers, holds two kinds of entries: verified connectors and community connectors. Verification is not a security audit, so a verified label shouldn't be read as one. Whichever label an entry carries, it is subject to the Anthropic Software Directory Policy and the Anthropic Software Directory Terms.